A developer building a bedtime-story app in Ruby finds that children stare at a blank screen until the whole story has been written. She wants the words to appear while Claude is still producing them.

Streaming solves this: the response is delivered piece by piece as it is generated. In the Claude API Ruby SDK, the way to stream is `client.messages.stream(...)`. It accepts the usual message parameters, such as `model`, `max_tokens` and `messages`, and returns a stream object with helpers for reading the output.

```ruby
stream = client.messages.stream(
  model: :"claude-opus-5-6",
  max_tokens: 64000,
  messages: [{ role: "user", content: "Tell a short story about a sleepy owl" }]
)

stream.text.each { |text| print(text) }
```

The model name here is a Ruby symbol, `:"claude-opus-5-6"`. Once the call has returned `stream`, the `stream.text` helper hands over each piece of the story for display.